**The plugin Settings tab in the Claude directory developer portal**

A plugin's **Settings** tab, found in the developer portal at claude.ai/directory/manage, lets the developer change three things about a Claude directory listing: the surfaces the plugin is listed on, the contact email, and the answer given on whether the plugin collects or transmits user data. The listing's name and short description work differently, since they come from `plugin.json` and the README of the live version.